A shell loop over Claude Managed Agents session events (beta) can work from three values per event: its type, its text and its error message. Anthropic's `ant` CLI reduces every event to those three with a GJSON transform. `type` is kept as is, `text` comes from the content block whose type is `text`, and `err` comes from `error.message`. For a loop on `ant` 2.14.1 or later with `jq`, and a session ID in `$SID`, the opening command is:

```sh
exec {stream}< <(ant beta:sessions:events stream --session-id "$SID" --transform '{type,text:content.#(type=="text").text,err:error.message}' --format jsonl)
```